**My task needs the output of one tool as the input to another. Can Claude do that, or do I have to split it into two user prompts?**

A single user request is enough, because Claude can chain tool calls to complete a complex task. After it receives one tool's result, it continues with another message containing a further tool use block, the part of a message that requests a tool call.

The Python reminder example in the Claude Academy course on Claude with Google Cloud's Vertex AI shows this. The user asks for a reminder 177 days after January 1st, 2050. Claude's first message requests `add_duration_to_datetime`, and the result is "Monday, June 27, 2050 12:00:00 AM". Claude's next message holds text and a second tool use block, which requests `set_reminder` for that date.